`role_ids` on a Claude Enterprise group, which lists the IDs of attached custom roles, has two empty-looking values in Admin API responses. An empty array, `[]`, means the group has no roles. A `null` means role data was temporarily unavailable, so the read was degraded. On `null`, retry the request to learn what the group actually holds.